**Q: What is the change_playbook.md file in the ad-manager skill for?**

It is a reference file in the ad-manager skill of Anthropic's small-business plugin, kept in the GitHub repository anthropics/knowledge-work-plugins at `small-business/skills/ad-manager/reference/change_playbook.md`. Titled the Change Playbook, it lists the ad account changes worth making and the approval gate, meaning the owner's explicit go-ahead, that each one needs before it happens. It covers budget changes, pausing and restarting, targeting changes and publishing a new ad. The premise is that every one of these changes spends, stops or redirects the owner's money. As the file puts it: "Recommending one is free. Making one requires a fresh yes."